**Old hosts ignore the company-wide list of host keys**

Priya maintains a system-wide `known_hosts` file for her company's Windows laptops, yet Claude Desktop's connections to a long-used build server never consult it. Claude Desktop reaches the host of an SSH remote session through either its built-in SSH client or an OpenSSH client. The built-in client reads only the user's own `known_hosts` file, and with `sshTransport` unset or `auto`, a host that the device has reached only with that client stays on it.

On a device with a usable OpenSSH client, Priya sets `sshTransport` to `system-openssh`. Once one connection succeeds with that setting, earlier use no longer keeps any host on the built-in client, even if she removes the setting later. If her organization uses a bootstrap server or the Enterprise Admin Console, she sets the value there, not only in the registry.